`scripts/proof_pack.py` computes the single verdict that the Code Modernization plugin for Claude Code gives each module. The verdict is PROVEN, PARTLY PROVEN (with what is missing) or NOT PROVEN (nothing ran, something differs, or a test fails). If the old system cannot run where the user works, as with a mainframe program or a system that only runs in production, old behavior can be checked only against recorded outputs, and the best possible verdict is PARTLY PROVEN.